**`logApiError`**

`logApiError(error, context)` is the example that the common-errors reference of the partner-built Zoom plugin for Claude uses to show logging Zoom API errors with context. It records an ISO timestamp, the status, code and message, and the endpoint, method and userId of the call. The entry is printed as JSON, and a line for sending it to a monitoring service is left commented out.

```javascript
function logApiError(error, context) {
  const logEntry = {
    timestamp: new Date().toISOString(),
    status: error.status,
    code: error.code,
    message: error.message,
    context: {
      endpoint: context.endpoint,
      method: context.method,
      userId: context.userId
    }
  };
  
  console.error('API Error:', JSON.stringify(logEntry, null, 2));
  
  // Send to monitoring service
  // monitoring.track(logEntry);
}
```